**`BetaAbstractComputerToolset20260801`: base class for desktop drivers**

`BetaAbstractComputerToolset20260801` connects Claude's computer use tool to a desktop from the Python or TypeScript SDK, and it is in beta. A driver is a subclass with a method for each tool it supports, for example `screenshot` or `left_click`. There are 17 tools, and implementing all of them is optional: those you implement are on by default, and the rest are sent to the API as disabled. Begin with a partner's driver. If you write your own, the `computer-toolset` directory in the claude-quickstarts repository has a minimal VNC example that is not production code.